**Enterprise custom roles: cloud sessions and Remote Control permissions**

Enterprise custom roles gained two permissions in Claude Code 2.1.310 (October 23, 2026): one for Claude Code cloud sessions and one for Remote Control. With them, Owners can control access to each feature by role. The same release changed admin settings, so that turning on Cloud sessions or Remote Control asked for confirmation and listed the custom roles holding that permission.